**How does an MCP client tell the authorization server which server the token is meant for?**

With the `resource` parameter from Resource Indicators for OAuth 2.0 (RFC 8707), which MCP clients MUST implement under the 2026-07-28 MCP authorization specification. It explicitly names the target resource for which the token is being requested. Three requirements apply, all at MUST level:

1. The parameter appears in both the authorization request and the token request, so sending it in only one of them is not enough.
2. It identifies the MCP server that the client intends to use the token with.
3. Its value is that server's canonical URI, as defined in RFC 8707 Section 2, for example `https://mcp.example.com/mcp`.